**Putting a Zoom Meeting SDK app into a Windows container image**

To containerize a Zoom Meeting SDK app for Windows, the image needs a base, the Visual C++ Redistributable and the app's own files. The base is `mcr.microsoft.com/windows/servercore:ltsc2022`. The redistributable, `vc_redist.x64.exe`, is fetched from `https://aka.ms/vs/17/release/`, saved as `C:\vcredist.exe` and installed with these lines:

```dockerfile
ADD https://aka.ms/vs/17/release/vc_redist.x64.exe C:\vcredist.exe
RUN C:\vcredist.exe /install /quiet /norestart
```

Three items are then copied into the working directory `C:\app`: the `SDK` folder, `x64\Release\YourApp.exe` and `config.json`. This recipe is the template Dockerfile from the Meeting SDK Windows reference in the partner-built Zoom plugin, kept in anthropics/knowledge-work-plugins.